Suppose your Claude Code plugin has a skill, and you want to test a request that a user would realistically type to trigger it. That request becomes the prompt of a case, and you add at least one grader to pass or fail the result. Each such case gets a separate subdirectory, and together they make up the eval suite for `claude plugin eval`, stored inside the plugin in a directory called `evals/`.